A session start message in Claude Tag that names a specific repository as not available or not configured means the repository isn't granted for that Slack channel. To check, open the channel from the **Channels** tab under **Claude's access** and look for the repository in its **Claude's access** table. It can be added on the channel's page, inherited from its workspace or the **Slack** page, or held by a bundle that applies there. After granting it, test in a new thread, which picks up every configuration change.